Yuki's consultancy keeps its agent definitions in a Git repository. She wants a Go sync tool that creates the missing ones, reads or changes existing ones, and prints an inventory.

Anthropic's Go SDK handles this with the beta methods under `client.Beta.Agents`. `New` calls POST /v1/agents, `Get` calls GET /v1/agents/{agent_id}, and `Update` calls POST /v1/agents/{agent_id}. All three return `*anthropic.BetaManagedAgentsAgent`. `List` calls GET /v1/agents and returns `*pagination.PageCursor[anthropic.BetaManagedAgentsAgent]`.

```go
agent, err := client.Beta.Agents.New(ctx, newParams)               // anthropic.BetaAgentNewParams
agent, err = client.Beta.Agents.Get(ctx, agentID, getParams)       // anthropic.BetaAgentGetParams
agent, err = client.Beta.Agents.Update(ctx, agentID, updateParams) // anthropic.BetaAgentUpdateParams
page, err := client.Beta.Agents.List(ctx, listParams)              // anthropic.BetaAgentListParams
```

The params types start with `BetaAgent`, while the response type is named `BetaManagedAgentsAgent`, a difference Yuki watches for when declaring variables.